`task_id` was added to the `get_task_output` control response in version 0.3.347 of the Claude Agent SDK for TypeScript. The field names the task that the reply is for. It was introduced for clients that share a session, so that each of them can tell which task a given response belongs to.